Dramatic and cosmic deep tones are what Anthropic's theme-factory skill lists under Midnight Galaxy, one of its 10 pre-set themes. A bold and modern tech aesthetic is named Tech Innovation, and fresh and organic garden colors are Botanical Garden. Soft and sophisticated dusty tones belong to Desert Rose, while the cool and crisp winter-inspired theme is Arctic Frost. All five descriptions appear in the skill's `SKILL.md` in the GitHub repository anthropics/skills.